**From both APIs served to owner references updated**

Getting self-hosted Claude Managed Agents sandboxes off a retiring GKE API begins with having the cluster serve `v1alpha1` and `v1beta1` together. Next you edit every sandbox values file and switch the environments over. After that, all objects are stored as `v1beta1`, that version is recorded as the only stored one, and owner references are updated. A check of the migration follows. This fixed sequence of six steps is the move to Agent Sandbox `v1beta1`.